**Q: Our tutoring agent solves one math problem per message, and correctness matters a lot. Doesn't the "second agent reviews everything" pattern apply to it as well?**

It doesn't. That pattern concerns the many items of a dynamic workflow run in Claude Managed Agents (beta), such as a large batch of contracts. An agent that handles questions one at a time works out each answer itself, with no extra solvers, checkers or voters and no client-side second model pass, however much accuracy is stressed. Each added pass multiplies the cost of every answer.

For better answers, supply the documents and tools it needs, tell it in the `system` prompt to check its work before replying, and raise its effort above the model's default (on Claude Fable 5.2 and Claude Mythos 5.2, above `high` only where a gain is measured). Checks in your own code that call no model are fine.